The value `2026-10-21` appears in the example curl request that removes an organization member through the Claude API, in the line `-H 'anthropic-version: 2026-10-21'`. Sending that line is not required by the beta Remove User endpoint, `DELETE /v1/organizations/users/{user_id}`, because the header it sets, `anthropic-version`, is defined for this endpoint as an optional string.